**Using `SKILL.md` as a map of four reference files**

Four data domains can share a single Agent Skill if the main file, `SKILL.md`, limits itself to an overview and navigation. A few words beside each link tell Claude what the linked file holds:

```markdown
# BigQuery Data Analysis

## Available datasets

**Finance**: Revenue, ARR, billing → See [reference/finance.md](reference/finance.md)
**Sales**: Opportunities, pipeline, accounts → See [reference/sales.md](reference/sales.md)
**Product**: API usage, features, adoption → See [reference/product.md](reference/product.md)
**Marketing**: Campaigns, attribution, email → See [reference/marketing.md](reference/marketing.md)
```

The detail sits in the `reference/` folder, with a separate file per domain. This arrangement comes from `bigquery-skill/`, an example of a domain-organized Skill.